The `call-summary` skill in Anthropic's knowledge-work-plugins sales plugin is run after a call with this command:

```
/sales:call-summary
```

The user pastes notes or a transcript, or names the call if a call recorder is connected. It returns a summary, a follow-up email draft, a team summary and proposed updates to the CRM, the customer relationship management system. According to the plugin's README, nothing is written to the CRM or sent until the user says so.